A ski-resort concierge on Claude Opus 5.5 builds its tool list in a different order on each request, adds `cache_control` markers, and deletes the lift-ticket tool after the slopes close. The developer wonders which habit harms the model's earlier reasoning.

Preserved thinking checks each `thinking` block against the system prompt, the set of tools and the earlier messages. Reordering the `tools` array and adding `cache_control` markers do not change that compared prefix. They are Tier 0 (not an edit) and need nothing.

Deleting the lift-ticket tool does change the tool set mid-conversation. That is a Tier 2 (Fixable) break, repaired once by switching to an append-only form, meaning one that leaves everything already sent unchanged. Withdraw the tool with `tool_removal` and leave its entry in `tools`. To add a tool mid-conversation, use `tool_addition`, likewise with the entry left in `tools`.